**Q: One `terraform apply` should bring up Claude Gateway on Cloud Run, container image and all, shouldn't it?**

It takes two passes. In the anthropics/claude-code example at `examples/gateway/gcp/terraform/`, Terraform creates the Artifact Registry repo but does not build or push the gateway image. You therefore start with a targeted apply that creates only the repo:

```bash
terraform init
terraform apply -target=google_artifact_registry_repository.repo
```

Terraform prints a warning about `-target` here, and that warning is expected. With the repo in place, you build the image and push it yourself, and only then run the full apply:

```bash
terraform apply
```

The order is targeted apply, then build and push, then full apply.